Priya, a nurse educator at a clinic group, is planning a long trip and needs more than the general vacation rules. She wants to know how many days she personally has left and whether her benefits enrollment went through.

A handbook describes the policy for everyone, so her own numbers have to come from somewhere else. In Anthropic's human-resources plugin, the policy-lookup skill can reach them when an HRIS, the company's HR information system, is connected; the skill names this connector with the placeholder `~~HRIS`. If that connection exists, the skill tells Claude to pull employee-specific details such as PTO balance, benefits elections and enrollment status. Priya can then ask about paid time off through `/policy-lookup` and have her balance included. These personal details are conditional on the HRIS being connected; the standalone mode works from questions and a pasted handbook.